Marta has spent twelve years securing payroll and billing software at a logistics firm. Her company now plans to deploy an AI system that carries out long tasks partly on its own, and she wonders whether the controls she already trusts will carry over.

Anthropic's guide "Zero Trust for AI Agents" tells her not to assume so. It states that "agentic AI introduces capabilities that existing security models were not designed to address." The reason lies in how the two kinds of software run. Traditional software, such as her billing system, executes predefined logic. Agentic AI systems work differently: they execute multi-step operations with varying degrees of autonomy. The guide treats that shift from fixed logic to autonomous, multi-step work as the origin of several new security considerations, which Marta has to examine alongside her existing ones.